**Tool reference: the Agility CMS MCP server, group by group**

The Agility CMS connector in the Claude marketplace is an MCP server, which exposes named tools that an AI assistant calls on a user's behalf. Its listing says that 27 tools span the whole authoring and publishing workflow, from discovering instances, locales, containers and sitemaps through to moving items and pages through approval. The four groups below include these tool names.

| Group | Tools |
|---|---|
| Discovery and lookup | `get_available_instances`, `get_current_user`, `get_locales`, `get_containers`, `get_sitemap`, `get_sitemaps`, `get_page`, `get_page_models` |
| Models and containers | `get_content_models`, `get_content_model_details`, `get_component_models`, `get_component_model_details`, `save_component_model`, `save_container` |
| Content and pages | `get_content_item`, `get_content_items`, `delete_content_item`, `delete_page`, `reorder_page_modules`, `manage_content_workflow`, `manage_page_workflow` |
| Media | `initialize_media_upload`, `list_media`, `delete_media` |

The groups differ in their mix of names. Every discovery tool begins with `get_`. The model group has four `get_` tools, two for content models and two for component models, plus two `save_` tools. The content and page group is the most varied, with two retrieval tools, two delete tools, a reordering tool and a pair of workflow tools.

These names line up with the capabilities that the listing describes in prose. It says an assistant can inspect or change content models, component models and page templates. It can retrieve, create, update, publish or delete content items across multiple locales, and it can compose pages from zones and modules. For media, the listing names uploading, browsing and removing, which match the three media tools in the same order.